**Q: I run Claude Code most of the day and use Cowork too. A colleague mentioned token-doctor from the AI Adoption plugin, but I assumed it just adds up a total. Is that all it does?**

It goes further than a total. token-doctor, one of the two skills in the AI Adoption plugin on the Claude marketplace, diagnoses where your Claude Code and Cowork spend goes. The plugin's listing names six things that the diagnosis covers: length distribution, marathon share, sub-agent fan-out, model mix, cache rebuilds and per-project health. So it covers how your usage splits across models and how each project looks, along with the other four measures. Both Claude Code and Cowork sessions are in scope, which matches how you work.